**Effort is set where I like it for the conversation overall. But now and then a user asks one really tricky question. Any way to get more reasoning on that message alone?**

Yes: steer thinking from the prompt. That is Claude Platform's approach for a single turn that is harder, or more routine, than the rest. Thinking is the reasoning Claude does before it answers, and the prompt for that turn can guide how much of it happens.

It works in both directions. Use it for the one tricky question that deserves deeper work, or for one trivial follow-up that needs little. Effort, the setting for how readily and how deeply Claude thinks, is what to adjust when answers are shallow or routine requests cost too much in general.